Running tests against an API, creating mocks, publishing docs and auditing security are among the tasks a Claude Code user might want handled by one plugin. The Claude marketplace listing for the Postman plugin claims all four, and adds three more: syncing collections, generating client code and discovering APIs. Those seven capabilities, as the listing presents them, make up the plugin's API lifecycle management.